# Decision Guide: Does the Contenta Converter Plugin Match the Task?

Contenta Converter is a plugin listed in the Claude marketplace. Three questions, each answered from its listing, show whether it matches an image task.

**1. Where are the computer and the files?**
The plugin gives an AI agent the use of Contenta Converter on a Windows PC. It is described as running locally, on the user's computer and on the user's files. A person whose images sit on their own Windows machine meets that description. Windows is the only operating system the listing names.

**2. What kind of work is needed?**
By the listing's account, the plugin handles batch image conversion (converting a group of images as one job), resizing, effects, metadata, PDF albums and slideshows. A request to resize a folder of pictures, assemble photographs into a PDF album or build a slideshow falls within that range.

**3. Which formats are involved?**
The listing claims support for more than 100 image formats. A shorter, named set appears in the description of contenta-image-processing, a component included with the plugin that is meant for use when a user asks to convert image formats:

- camera RAW
- HEIC
- AVIF
- JPEG XL
- PSD
- PDF

That set is introduced with the word "including," so it gives examples and is not a complete catalogue. A conversion request involving any of these six matches the component's stated purpose directly. For a format outside the six, the listing offers the overall figure of 100+ but does not name the format.